For Language Server Protocol (LSP) integration with Shopify Liquid templates, the Claude plugin marketplace has a listing from Shopify itself. Shopify describes the plugin in one line: "LSP integration for Shopify Liquid templates via the Shopify CLI theme language server." The theme language server from the Shopify CLI is therefore the component that supplies the integration, and the plugin's name is Liquid LSP.